**The directory slug of a Claude connector**

A connector's slug is the identifier that ends its Claude directory address. It is fixed after publication and determines the permanent listing URL:

```text
https://claude.ai/directory/connectors/SLUG
```

Display names can be changed via the dashboard, but the URL slug cannot. Developers can share the URL from their own documentation or from a **Connect to Claude** button, which sends users directly to the listing.